**`allowed_domains` checked against `allowed_hosts`**

`allowed_domains` on an enabled web tool in Claude Managed Agents has been validated against the environment's `allowed_hosts` since October 7, 2026, when networking is `limited`. An entry outside `allowed_hosts` causes a 400 error at session creation, or on a session update that adds it. Matching is exact: an `allowed_hosts` entry covers one host unless it begins with `*.`, so `["example.com"]` does not contain `docs.example.com`. Resolve the error by dropping the `allowed_domains` entry or adding its host to `allowed_hosts`.